**Two kinds of project analytics**

Project activity is available from two separate beta endpoints, so a developer using the Anthropic TypeScript SDK has to pick the right one. A result typed `BetaAnalyticsSessionProjectActivitiesPageCursor` comes from GET /v1/organizations/analytics/projects, called as `analytics.projects.list`. A result typed `BetaAnalyticsProjectActivitiesPageCursor`, without "Session" in the name, comes from the nested GET /v1/organizations/analytics/apps/chat/projects, called as `analytics.apps.chat.projects.list`. Each hangs off `client.beta.organization`.

```ts
// GET /v1/organizations/analytics/projects
client.beta.organization.analytics.projects.list({ ...params })
// GET /v1/organizations/analytics/apps/chat/projects
client.beta.organization.analytics.apps.chat.projects.list({ ...params })
```